**The webhook TTL as a resource-control knob**

The webhook TTL, granted through `refreshBefore` in the `events/subscribe` response, is the server's resource-control knob in the MCP Events Extension proposal (SEP-3415, 2026-10-05). Short grants give a server refresh-driven cleanup and let it keep subscriptions as in-memory soft state, which expiry removes once a client stops refreshing. Long grants mean the server has chosen to hold subscription state for that whole period, and it should store that state durably enough to honor what it granted.